Half price on cache reads, and no other price change: a developer updating a cost estimate from Claude Sonnet 5 to its successor adjusts that one line. A cache read is the charge for repeated context served by prompt caching on the Claude Platform, and its price varies from model to model. On this successor it was $0.20 USD per million tokens at launch, and Anthropic's caching factors for its SWE-bench Pro coding runs also use $0.10 USD per million tokens. The successor is Claude Sonnet 5.5.